**How do I tell which Claude Code version my desktop session is running?**

*I'm in the Code tab of the Claude Desktop app, and About Claude only gives me the app's number. Where's the Claude Code number?*

Open a local session in the **Code** tab and type this into the prompt box:

```
/status
```

Look for the row labeled **Claude Code**. It shows the version that session runs, in a form such as `2.1.286`. That number is separate from the desktop app version under **About Claude**, because in a local session the Code tab runs its own copy of Claude Code, and that copy carries its own version number.